Before launching a laundry pickup assistant on `claude-opus-5-6`, a developer reviews its one operation and finds a two-word label: "Book pickup." She asks where an hour of polish would help most.

For custom tools in Claude Managed Agents (beta), which are operations your own code runs, an extremely detailed `description` is by far the most important factor in performance. More context makes Claude better at determining when and how to use the tool. Aim for three to four sentences, and more for a complex tool. Cover what the tool does, when to use it and when not to, what each parameter means and changes, and any important caveats or limitations:

```json
{
  "type": "custom",
  "name": "pickup_book",
  "description": "Books a laundry pickup for the current customer. Use it after the customer confirms a day, and not to change an existing pickup. The day parameter sets the collection date. Same-day pickups are not offered.",
  "input_schema": {
    "type": "object",
    "properties": {
      "day": {"type": "string", "description": "Collection date"}
    },
    "required": ["day"]
  }
}
```